A film-production company has an agent on Claude Managed Agents that organizes footage files and updates a shot tracker through an MCP server. The developer wrote a growing pile of if-statements to sort tool calls into those that proceed and those a person should see.

The `auto` permission policy, added to Claude Managed Agents on September 10, 2026, moves that decision to the server. The server evaluates each agent or MCP tool call and picks one of three outcomes: it runs the call, denies it, or pauses for the developer's approval.

Each decision is visible in the session's events. Both `agent.tool_use` and `agent.mcp_tool_use` events report how the call was evaluated in an `evaluation` field, alongside `evaluated_permission`. Since some calls still pause under `auto`, the company needs to keep a way for someone to approve them.